**`CMA_SANDBOX_MAX_IDLE` and the pre-restart wait**

`CMA_SANDBOX_MAX_IDLE` determines how long to pause before restarting a Docker Compose stack of self-hosted Claude Managed Agents to enable or change the file store used by the preview Files API. Stop your clients, use a separate terminal to confirm that no session is `running`, and then wait for the variable's value plus 1 minute. Where the variable is unset, the wait is 2 minutes. Idle sandboxes use this time to save their memory store files.